# Planning around the 24-hour mark for asynchronous Claude jobs

Twenty-four hours is the longest a developer waits to access results from a batch of Claude Messages requests. If every message finishes sooner, results are accessible then, and for most batches that happens within 1 hour. A batch still unfinished at 24 hours expires. These timings govern Message Batches created through the Message Batches API.